A product manager keeps a tidy project folder and does not want stray files appearing in it while she experiments with pulling together her company's writing rules. She also wants to know where the finished result will land.

In the Brand Voice plugin's discovery workflow, the brand voice guidelines go to one path inside the user's working folder:

```
.claude/brand-voice-guidelines.md
```

They are saved there once she approves them. The orientation message that the discover-brand skill gives Claude to share at the start lists Save as the fourth and last stage, after Search, Analyze and Generate guidelines, and says, "Nothing is written until that step." By that account she can review the discovery report and the generated guidelines before the file is created.